**We added streaming and a status line to our Claude API chat product. Users say it feels snappier, but total response time on the dashboard is about the same. Did it fail?**

That outcome is what these levers are expected to give. Streaming and a status line belong to the group that addresses silence before the first visible output. The group also includes the thinking display, a spoken holding phrase and skipping thinking up front. They change how long the wait feels more than how long it is, which matches what your users and your dashboard report.

One caution if you try the thinking display next: a display setting can delay the first text, so time when that text arrives before and after the change.